**Can I tell Claude Code's auto mode what's dangerous in my setup, as opposed to what's safe?**

Yes, through the sensitivity slots of the `autoMode.environment` setting, which name what the classifier's protective rules handle as high-risk. There are three. Sensitive data locations & audiences covers where sensitive material lives and who may receive it. Sensitive remote targets lists the namespaces, hosts, or containers that count as production. Protected IaC scopes lists infrastructure resources for which an apply or destroy should always require you to name the change. Write each as a prose entry in the array, in `~/.claude/settings.json` or managed settings, and include `"$defaults"` to keep the built-in entries.